**Splitting tool results around a reminder causes a 400**

An agent that sends one tool result in a user message, then a system reminder, then a second tool result in another user message gets a 400 error from the Claude API. The reminder is followed directly by a `user` message, and an `assistant` turn is required between them. The fix is one user message holding all of the round's `tool_result` blocks, with reminders after it. Marking the reminder as a turn-scoped system message, with the beta `clear_at: "next_user_message"` field, gives no exemption from these placement rules, even after it has cleared.